**Wouldn't a model advising itself be disallowed?**

*I'm trying the advisor tool with Claude Sonnet 5.6. I assumed the advisor had to be a different model, so I was going to name the previous Sonnet.*

You have the two cases reversed. With the advisor tool, which is in beta, Claude Sonnet 5.6 accepts fewer advisors than before, and Claude Sonnet 5.5 is not among them. A Claude Sonnet 5.6 request that names Claude Sonnet 5.5 as the advisor returns a 400 error.

Claude Sonnet 5.6 itself, on the other hand, is a supported advisor. Name it, or another supported model, as the advisor. Any existing setup that uses Claude Sonnet 5.5 in that role needs the same switch when it moves to Claude Sonnet 5.6.